**I assumed that letting Claude reason between tool calls would rule out zero data retention. Is that true?**

That assumption is mistaken. Interleaved thinking, the Claude feature in which reasoning happens after a tool returns and before the next call or answer, is eligible for zero data retention (ZDR). The applicable endpoint is `/v1/messages`, which belongs to the Messages API.

One condition comes with that status: restrictions apply to Covered Models, a category of models that Anthropic defines. The feature's eligibility therefore doesn't settle the question for every model. Check whether the model you call is a Covered Model, and which restrictions apply to it, before you count on ZDR for those requests.